**Q: I'm curious where Claude Duet actually does its work. And if it's always running, isn't it going to ping me all day long?**

Claude Duet, Anthropic's proactive agent in research preview, does its work on its own computer in the cloud and uses the apps that you connect to it. You tell it what you need, and it sends you a message when the job is finished or when it needs a decision from you. On the question of interruptions, Anthropic says that Claude Duet is always on but exercises good judgment about when to reach out and knows what can wait. Anthropic also cautions that, as a research preview, it may miscalibrate what is urgent.